**The `"default"` value of `fallbacks`**

Passing `"default"` to `fallbacks` turns on server-side fallback (Claude Messages API, beta) with the model choice left to Anthropic. A refusal is retried on the model recommended for that refusal's category. Where a category has no recommended model, the request remains refused. In Python:

```python
client = anthropic.Anthropic()

response = client.beta.messages.create(
    model="claude-opus-5-6",
    max_tokens=1024,
    fallbacks="default",
    messages=[{"role": "user", "content": "How do I prevent buffer overflows in C?"}],
    betas=["server-side-fallback-2026-07-01"],
)
print(response.model)
```